A site reliability engineer has a Java health check that reports when Claude's monitoring data last reached his company's collector and what the latest failure was. It uses the beta API, and after an SDK upgrade the fields it read are no longer where they were.

Anthropic Java SDK 3.23.0 (2026-12-16) added support for telemetry destinations outside beta and removed deprecated fields from the beta resource. The beta telemetry destinations resource stopped sending a beta value by default and took on the same fields as the generally available API.

He makes two edits. The health check reads `last_error`, `last_error_at` and `last_success_at` under `delivery_health.traces` instead of directly under `delivery_health`. His teardown script reads `telemetry_destination_id` from the API's response to a delete, which has that field instead of `id`.